# On-call runbook: refusal retries cost more than expected

**Alert:** spend on retried Claude requests stayed high after fallback credit was added. Fallback credit is a Messages API beta (`fallback-credit-2026-07-01`) in which a refusal returns a token that discounts a retry on another model. Check these causes in order.

**1. Did the traffic come from an unsupported path?** Managed Agents don't offer fallback credit. Batch processing is excluded in both directions: no tokens are returned and none are redeemed. Remove that traffic from the comparison.

**2. Was `resumption` on?** Inspect the refusal's `stop_details`. For a request that uses Resumable Messages, `fallback_credit_token` and `fallback_has_prefill_claim` both read `null`. This is expected behavior. Such requests get the same credit from their resumption token when retried on another model.

**3. How much did the first model read from its cache?** That amount is all that the credit covers. When a credit is redeemed, the retry's `usage` reports those tokens under `cache_read_input_tokens` rather than `cache_creation_input_tokens`. A conversation with few cache reads has little to move, and the retry's other tokens and the refusal itself are billed as usual.

**4. Are server tools being billed twice?** Look for refusals where server tools had run and `fallback_has_prefill_claim` was `true`. The token is usable in that state only if the retry continues the partial response, which means sending the refused `content` as a final assistant message. A retry that restarts the answer can run those tools again and be charged for them again. Retries sent without any token carry the same risk, and some refusals have no token.

Record which step explained the spend before closing the alert.